A nightly Python job at a customer-support software vendor lists every user profile in one pass to report which clients are approved for enterprise safeguards. Every row shows `None`, even for clients known to be approved.

The job is reading the wrong endpoint. On Claude Platform, a customer's Enterprise Frontier Safeguards (EFS) status sits in the user profile's `programs.efs` field, but listing user profiles returns that field as `null`. Each language shows the empty value its own way: `None` in Python and Rust, `nil` in Ruby, and `Optional.empty()` in Java. The empty value therefore says nothing about approval.

The fix is to retrieve each customer's profile individually:

```
GET /v1/user_profiles/{id}
```

That response contains the `programs.efs` object, including `status` and `features`, which the job can write into its report.